**Q: Our Claude apps gateway doesn't offer Haiku 4.5. Last I checked, that meant Claude Code's background tasks fall back to the main model. Still true?**

That was the rule from Claude Code v2.1.295 through v2.1.353, which used Haiku 4.5 or else the main model. After those versions there is a middle step. Signed in to a Claude apps gateway, Anthropic's self-hosted gateway, Claude Code picks the model for background tasks such as session titles in this order:

1. Haiku 4.5, if the gateway offers it and the `availableModels` and `deniedModels` settings allow it
2. The newest Haiku that the gateway offers and those settings allow
3. The main model, if there is no such Haiku

Pinning a model with `ANTHROPIC_DEFAULT_HAIKU_MODEL` overrides this selection.